"Cyber at the Frontier, Level 1," Anthropic's workshop on using Claude for security defense, sends attendees away with next steps for 30 days and three numbers to track. The first number is the time from a finding to a fix running in production. The second is people-minutes per fix. The third is findings closed with proof.